At the end of a reorganization, a cloud-hosting reseller runs a teardown script that unlinks Claude setups from old Slack channels. It succeeds everywhere except the incident channel, where it gets `400` no matter how often it retries.

Retrying the same request won't help. The Claude Tag API returns `400` for both attach and detach requests in two cases: when the Bundle (the setup being linked) is the on-call Bundle, and when the Slack channel or workspace is one that an on-call setup manages. The second case depends on the channel, so even an ordinary Bundle can't be attached or detached there.

The script should skip the on-call Bundle and every channel or workspace under an on-call setup, listing them for a person to review. The Claude Tag API is a beta available only to Claude Enterprise organizations.